`ccr_agent_created` is an activity type in the Claude API's compliance activity feed (GET `/v1/compliance/activities`) that records the creation of a Claude Code agent. It identifies the agent in three string fields. `agent_id` is the agent's `cagt_…` identifier, for example "cagt_01HX...". `display_name` is the display name that the agent had at creation time. `slug` is the agent's URL-safe identifier, which is unique within the organization.